**Q: I'd like to see how my Claude Managed Agents agent does on another model, just once. Do I really have to publish a new agent version for a throwaway experiment? Our version history is getting messy.**

No new version is needed. When you create a session in Claude Managed Agents (beta), pass `agent` as an object with `type: "agent_with_overrides"`. That form alters parts of the agent's configuration for a single session, the running instance of your agent inside an environment. Trying a different model and granting one extra tool for one session are typical uses. Here is the model case in the Python SDK:

```python
trial = client.beta.sessions.create(
    agent={
        "type": "agent_with_overrides",
        "id": agent.id,
        "model": {"id": "claude-sonnet-5-6"},
    },
    environment_id=environment.id,
)
```